**Capabilities page: organization web search settings**

The Capabilities page of the Claude Console holds an organization's web search settings, and they apply to `web_search` in Claude Managed Agents sessions (beta header `managed-agents-2026-04-01`). When an administrator disables web search, each `web_search` call gives the agent an error result and the session carries on. When the organization restricts search domains, the agent sees only results permitted both by those restrictions and by its own per-tool lists, `allowed_domains` or `blocked_domains`.